A follow-up email should bring something new or stay unsent. In one worked example, the weak version only says "just following up on my note below," while the strong version adds: "Corwin & Bay went from 9 separate contracts to 1 last year, came out 14% cheaper. Same setup as yours." The reason given for avoiding bumps with no content is that they show the sender has nothing to add, convert badly and spend goodwill. Claude receives this guidance from the outreach-composer skill in the Small Business plugin from Anthropic.